**Anthropic C# SDK 12.59.0: unrecognized server-sent events**

Version 12.59.0 of the Anthropic C# SDK, dated 2026-10-20, included one change to the client itself: it began yielding server-sent events with unrecognized event names. Server-sent events are the named events that a server delivers over a streaming response. After this release, an event whose name the SDK does not know is passed along to the calling code.